**Sorting a mixed `agents` list during an upgrade**

An old `coordinator` block in Claude Managed Agents (beta) may hold both delegates and an advisor, a model that the agent consults mid-turn, in one `agents` list. The `multiagent_20261001` type separates them. Delegates such as `"agent_abc123"`, `{"type": "agent", "id": ..., "version": 4}` or `{"type": "self"}` are copied unchanged into `subagents.predefined_agents`. The advisor is rewritten as `advisor: {"type": "enabled", "model": ...}`. When the upgrade enables `workflows`, include in that same update a `system` prompt line such as "For a change across many files, start a workflow run that reviews them in parallel."